Whether a document gets the header `PRIVILEGED & CONFIDENTIAL — ATTORNEY WORK PRODUCT — PREPARED AT THE DIRECTION OF COUNSEL` depends on who receives it. Internal work product, meaning the post-send checklist and the intake file, is marked with it. The demand letter itself is sent outside to the counterparty and must go without it. That split is set by the demand-draft skill in the claude-for-legal litigation-legal plugin.